A customer may never hear from Anthropic that their own key or bucket has stopped working when they get Enterprise Frontier Safeguards (EFS) through a platform. Telling them is the platform's task, and the repair happens in the customer's cloud account. Customers holding a bucket should be asked to confirm that new objects continue to arrive, because the platform can't count on email alone. That email usually goes to the platform's organization when a key is revoked or disabled or a bucket fails its daily check.